A security reviewer has been asked what stops an unattended coding agent from running any shell command it likes, and where its spending is capped.

In anthropics/riv2025-long-horizon-coding-agent-demo, the archived AWS re:Invent 2025 demo, she should open the `src/` directory of core modules. `src/security.py` is the enforcement layer: it holds the pre/post tool hooks, functions that run before and after the agent's tool calls. Every bash command passes through `bash_security_hook`, and every file operation passes through `universal_path_security_hook`. The security allowlists are constants in `src/config.py`, alongside the model and ports. Spending is handled in `token_tracker.py`, which tracks token usage and cost limits, while `cloudwatch_metrics.py` publishes heartbeat metrics. The README asks anyone adapting the code to review the command allowlist against their own threat model.